**Q: We've used the claude-for-legal regulatory plugin for a while. I approved yesterday's overdue reminder, so surely the same reminder can go out on schedule without asking me again?**

It can't. The gap-surfacer skill in the regulatory-legal plugin of Anthropic's claude-for-legal repository requires confirmation for every Slack send, whether it is an assignment notice, an overdue reminder, a bulk notification or a status report. Claude is told to show you exactly what it is about to send and to whom, in the form "I'm about to send this to [N] people: [preview].", and then to wait for an explicit yes.

The skill rules out the usual shortcuts by name: "Never send without the confirm. Not on a cadence. Not in a batch. Not because it was sent yesterday."